**How can my code tell whether a Claude model supports web search?**

*Users of my app pick their own model from a dropdown. I'd like to hide the search toggle for models that can't do it, ideally without hardcoding a list or firing a test request. Possible?*

Yes, ask the Models API. Look up the model there and read this value:

```
capabilities.server_tools.web_search.supported
```

It tells you whether that model accepts the web search tool, which is the tool that lets Claude pull in real-time web content and cite it. Because the check happens ahead of any message request, your app can decide whether to show the toggle, or whether to include `web_search` in `tools`, before it sends a prompt.